Someone who wants to know which questions still lack answers, or what remains outstanding across their current request for proposal (RFP) projects, can ask Claude and stay in the same conversation. A search of every record in their content library works the same way. The Claude marketplace listing for the AutoRFP.ai connector describes these abilities, and using them depends on having an AutoRFP.ai account.